When a PHP application should handle a Claude reply as a sequence of events, the Anthropic PHP SDK delivers it over Server-Sent Events, abbreviated SSE. An ordinary `foreach` loop consumes those events, and `$event->type` tells what kind each one is. The method that opens such a stream is `createStream`, found on `$client->messages`:

```php
$stream = $client->messages->createStream(
    maxTokens: 1024,
    messages: [['role' => 'user', 'content' => 'Hello, Claude']],
    model: \Anthropic\Messages\Model::CLAUDE_OPUS_5_6,
);

foreach ($stream as $event) {
    echo $event->type . PHP_EOL;
}
```